**Q: I've been reading through the k12-teacher-skills repo. Does an ELA lesson have to give students an organizer of some kind, and how does it stay in sync with the teacher's plan?**

The `k12-lesson-plan-creation` skill requires every ELA lesson to include at least one visual scaffold that appears concretely on the student page. It can be a `fill_table` organizer or an annotation key. The scaffold is registered in `shared` and pulled via `from_shared`, so the same scaffold also appears in the lesson plan, with the teacher-facing rationale beside it. A second rule for all ELA lessons concerns time: Claude is told to keep both the overall timing and the timing of each part realistic, and not to overload the lesson.